A communications manager reads a draft an AI produced from a chat discussion, and the emphasis feels off. She wonders what went wrong and what her own job is now that the drafting is fast.

Hema Thanki of Anthropic's product marketing team hit this while making customer collateral with Claude Tag, which lets people tag @Claude in Slack threads. She noticed that a truncated thread had skewed the framing, and she fixed it by pasting in the fuller context. Anthropic's August 28, 2026 article on Claude Tag says her time did not go to hours of researching and drafting. It went to challenging accuracy, supplying sources, and deciding what information to include, which the article describes as tasks that required human judgment and made the customer asset stronger.